"Zero Trust for AI Agents," a guide from Anthropic, organizes its security principles into three capability tiers named Foundation, Enterprise and Advanced. The tiers are cumulative, with each one building on the tier before it. An organization that advances from Foundation to Enterprise therefore strengthens the controls it already has in place rather than replacing them.